**Choosing which sections a CLAUDE.md file needs**

A project's CLAUDE.md file does not have to cover every possible topic. An author picks only the headings that are relevant to the project from a menu of eight, which runs from Commands and Architecture through Key Files, Code Style, Environment and Testing to Gotchas and Workflow. That menu, together with the advice that some of the eight can be left out, comes from the `templates.md` reference of the claude-md-improver skill in the claude-md-management plugin, found in Anthropic's claude-plugins-official repository.